Signing in to your product and adding your connector to Claude are separate actions, and the first never performs the second, even when the person used signing in with Claude (a beta service on Claude Platform). To help these users add the connector, give them a link on the page that comes right after sign-in. Point it at your connector's listing, substituting the listing's slug for `SLUG`:

```text
https://claude.ai/directory/connectors/SLUG
```

Present the link as a button labeled **Connect to Claude**.